**A lost-and-found desk that mislabels everything**

Stadium staff snap each found item, and Keisha's tool asks Claude Opus 5.6 (`claude-opus-5-6`) to describe it for a searchable list. A scarf was logged as a towel. Her Messages API requests turn out to use 150-pixel previews, many of them sideways and blurry.

Claude Opus 5.6 works best with clear images that are not too blurry or pixelated. It might hallucinate or make mistakes on low-quality images, rotated images, or very small images under 200 pixels, and her previews are all three.

When an interpretation seems wrong, the steps are:

1. Ensure the image is clear, high-quality and correctly oriented. Keisha sends the upright originals.
2. Try prompt engineering techniques to improve the results.
3. If the issue persists, flag the output in claude.ai with thumbs up/down, or contact the support team at support.claude.com.